**The `decline` and `cancel` actions of a Claude Code Elicitation hook**

`decline` and `cancel` are two values of the `action` field that a Claude Code Elicitation hook can return when an MCP server requests user input mid-task. With `"action": "decline"` the server receives `decline`, and with `"action": "cancel"` it receives `cancel`. In both cases the hook exits 0, prints the action inside `hookSpecificOutput`, and no dialog is shown. A declining hook prints:

```json
{
  "hookSpecificOutput": {
    "hookEventName": "Elicitation",
    "action": "decline"
  }
}
```